**A paid Claude account that appears as free**

A real estate agent signs in to Claude on a new laptop and sees a free account, although she has paid for Claude Pro on the web for months. Before buying the plan again, she should check two causes, which apply equally to web-purchased Pro, Max, and Ultra plans.

The first is the email address. She may have logged in with a different email from the one that created the paid account, so she should try signing in with any alternative emails she may have used, such as her personal address in place of the agency one.

The second is a failed payment. If the payment method failed, the account may have been downgraded. Settings > Billing shows the recent payment status, and she can update the payment method or billing details there if needed.